**Picking up a conversation, changing accounts or finding commands in Claude Code**

Three common needs each have a command inside a running Claude Code session. To carry on with an earlier conversation, type `/resume`. To change to a different account later, or to authenticate again, type `/login`. A user who does not know which commands exist can see the available ones by typing `/help`.